**Code review: `managed` policies in a Claude apps gateway `gateway.yaml`**

The submitted change defines role-based policies. The identity provider (IdP) sends the contractor group as `eng-contractors`.

```yaml
managed:
  policies:
    - match: { groups: [Eng-Contractors] }
      cli:
        availableModels: [claude-sonnet-4-6]
        sandbox:   # only the one setting contractors change
    - match: { groups: [no-web] }
      cli:
        permissions: { deny: ["WebFetch", "WebSearch"] }
    - match: {}
      cli:
        availableModels: [claude-opus-4-8, claude-sonnet-4-6, claude-haiku-4-5]
        sandbox:   # the organization's full sandbox settings
```

**Ordering: approved.** Specific groups come first and the `match: {}` catch-all, which matches every authenticated user, comes last.

**Group casing: change required.** A `groups` matcher succeeds when the JWT's `groups` claim contains any listed group, and the comparison is case-sensitive. `Eng-Contractors` will not match `eng-contractors`. Only `email_domain` matching ignores case. It compares the part after the last `@` in the `email` claim and takes one domain per policy.

**Overlapping roles: change required.** Policies are evaluated in order, and by default only the first match is merged onto the catch-all. A contractor who is also in `no-web` gets the contractor policy alone and keeps both web tools. Either add `permissions: { deny: ["WebFetch", "WebSearch"] }` to the contractor policy, or set `policy_mode: layered` beside `policies` to apply every match, which requires Claude Code v2.1.316 or later on every gateway replica.

**`sandbox`: change required.** A `sandbox` block in a specific policy replaces the catch-all's block. Copy the rest of the catch-all's settings into the contractor block.

**Suggestion.** Add `enforceAvailableModels: true` to the catch-all. The Default option in `/model` then resolves inside each policy's list, and the contractor policy inherits the key.